**Q: A colleague told me you can set up Clarify's own agents from inside a Claude chat. Did I understand that correctly?**

Your colleague has it right. The Clarify plugin, a CRM integration in the Claude marketplace, lets users build and configure Clarify Agents from Claude. Its listing claims that this can "automate your entire GTM motion," where GTM stands for go-to-market. Three tools in the plugin relate to agents: create-or-update-agent, delete-agent and get-agents. Creating and updating share the single tool name create-or-update-agent, whereas ordinary CRM records have two separate tools, create-records and update-records.